# Questions about observing Claude Desktop through a Claude apps gateway

**How does Claude Desktop find the gateway?**
Its managed configuration sets `bootstrapUrl` to `<listen.public_url>/user/bootstrap` on the same Claude apps gateway that serves Claude Code. From that URL it derives the OAuth issuer, completes a device-code sign-in, and reads its configuration from the response.

**Where are those bootstrap requests visible?**
In the gateway's audit log, where every request appears under one of two names: `desktop_bootstrap.serve` or `desktop_bootstrap.denied`.

**Where does Claude Desktop send telemetry?**
To the gateway. The bootstrap response includes an OTLP (OpenTelemetry Protocol) endpoint pointing at the gateway itself, plus identity attributes for the signed-in user, and the gateway passes what it receives on to the destinations in `telemetry.forward_to`. Both `telemetry.forward_to` and `listen.public_url` must be set in `gateway.yaml` for the endpoint and attributes to be included.

**Which encoding does it use?**
A single encoding covers all signals. It is `http/protobuf` unless the policy's `env` sets `OTEL_EXPORTER_OTLP_PROTOCOL`, or one of its per-signal variants, to `http/json`. This policy selects JSON:

```yaml
managed:
  policies:
    - match: {}
      cli:
        env:
          OTEL_EXPORTER_OTLP_PROTOCOL: "http/json"
      desktop: {}
```

Since the encoding is shared, setting one per-signal variant to `http/json` moves every Claude Desktop signal to JSON.

**Why does a protobuf-only collector reject Claude Desktop's exports?**
Check the Claude Code version on the gateway server. Before v2.1.261, the bootstrap response specified `http/json` regardless of the policy, and collectors accepting only protobuf turned those exports away. On v2.1.261 or later, check the policy's `env` for an `http/json` value.